**A second opinion that has seen the whole session**

When Claude pauses a Claude Code task to ask another model for guidance, that model is given the entire conversation so far, with all tool calls and their results included. In a debugging session where one error keeps coming back, this means the earlier tool calls and their output are part of what the second model reads. Claude takes the guidance that comes back, applies it, and then resumes. The model consulted this way is the advisor, and the feature is Claude Code's deprecated advisor tool.